Henrik suspects that the bare prompt in his science Q&A app leaves Claude too little direction, but he doubts that one extra line could make a measurable difference.

The prompt evaluation example in the Claude Academy course "Claude with Google Cloud's Vertex AI" tests this kind of edit. Three questions were merged into each prompt version, a grader scored the responses, and the scores were averaged. Prompt v1, written in Python, scored 7.66:

```python
prompt = f"""
Please answer the user's question:

{question}
"""
```

Prompt v2 adds one more specific instruction and scored 8.7:

```python
prompt = f"""
Please answer the user's question:

{question}

Answer the question with ample detail
"""
```

The higher score is objective evidence that the added line improved the prompt in that example. Henrik can run both of his versions through the same workflow to measure his own edit.